The restore procedure for self-hosted Claude Managed Agents does two things: it swaps the deployment's database for a backup, and it starts the release from which that backup was taken. Operators need it when they roll back an upgrade and the old release refuses the migrated database. The procedure also works with no release change, and its words "old" and "new" then both refer to the release being run. Either way, everything that clients have written since the backup started is discarded.